An admin may need to see in a tool's logs exactly which actions came from Claude, or may need to cut off Claude's access while leaving every other user's access as it is. Both are possible when the Claude Tag agent has an identity in that tool that nobody else shares. Creating a dedicated account for the agent in each connected service is what provides this.